**`:ask` in, `"deny"` out: Symbols and Strings in Ruby Managed Agents code**

`:ask`, `:requires_action` and `:"agent.message"` are Symbols, the form in which Ruby code compares fields on events received from Claude Managed Agents (beta). They are checked against `evaluated_permission`, `stop_reason.type` and `event.type` respectively. Outgoing hashes given to `send_` hold plain strings instead. A single tool-approval step shows both forms:

```ruby
if event.evaluated_permission == :ask
  client.beta.sessions.events.send_(
    session.id,
    events: [{type: "user.tool_confirmation", tool_use_id: event.id, result: "deny"}]
  )
end
```

The mistake to avoid is testing `event.type` against the string `"agent.message"`.